A colleague inherits a customs-form helper built on the Claude API and suspects that a good setup was eliminated early in last quarter's speed study. The winners are documented, but she needs the early eliminations and the figures behind them.

If the study was a measured latency search, which weighs many changes on an eval, its report has an added section for this: "combinations by configurations". A configuration is one mix of model, effort and thinking, and a combination is a set of other changes switched on together and tried on the best configurations. The section records three things: what the first pass dropped, the number it was dropped on, and what was left out. A developer writing the report fills in all three, so a later reader can check each early cut against its figure.